File IDs in the Claude Compliance API (Claude Enterprise only) are opaque strings for download and metadata calls. The endpoint is chosen by where the ID came from, not by its first characters. The documented Get chat messages example shows mixed prefixes inside a single array, with other fields trimmed here:

```json
{
  "generated_files": [
    {"id": "claude_gen_file_01TbR8wAcCeFhJkLnPqStUvX", "filename": "requirements_summary.csv"},
    {"id": "claude_file_01Qm7RzKdTgWnYbVx3HcLpE5", "filename": "requirements_tracker.xlsx"}
  ]
}
```

Only one operation depends on the prefix: deleting files that Claude gave a user.